**Which branches should my tests for `get_max_possible_tokens` cover?**

*I inherited this Python function for the Claude Messages API:*

```python
def get_max_possible_tokens(client, prompt):
    response = client.beta.messages.create(
        model="claude-opus-5-6",
        messages=[{"role": "user", "content": prompt}],
        max_tokens=20000,
    )
    match response.stop_reason:
        case "model_context_window_exceeded":
            print(f"Generated {response.usage.output_tokens} tokens (context limit reached)")
        case "max_tokens":
            print(f"Generated {response.usage.output_tokens} tokens (max_tokens reached)")
        case _:
            print(f"Generated {response.usage.output_tokens} tokens (natural completion)")
    return next((block.text for block in response.content if block.type == "text"), "")
```

Cover three, each reporting `response.usage.output_tokens`. With `model_context_window_exceeded`, the context limit was reached. With `max_tokens`, exactly the requested amount was generated. Any other value is reported as natural completion.

Keep the 20000 in this non-streaming call, because the Python SDK requires streaming for `max_tokens` above about 21k. Requests with Resumable Messages (beta) enabled follow that feature's steps for the first two stop reasons.